**Is `auto` just a built-in list of safe and unsafe tools?**

No, it works call by call. When a tool in Claude Managed Agents (beta) is under the `auto` permission policy, the server evaluates each call before that call runs. The tool's identity is only one input. The server also considers context such as the input passed to the call, the calls the agent made earlier, and your intent, which means what you have asked for.

Because that context changes from one call to the next, the verdict isn't fixed per tool. Two `bash` calls in the same session, for instance, can be treated differently. If you want one fixed behavior for a tool, the other two policies provide it: `always_ask` holds every call for your approval, and `always_allow` runs calls without a check.